Your bucket, the customer's bucket, or Amazon's storage: an end customer's data ends up in one of these when your company resells access to Claude through Amazon Bedrock. The Safety Case reviewer follows the storage, so it is you, the end customer, or Amazon respectively. The first two arrangements are open only to eligible customers and differ in which party holds the S3 bucket and KMS key. Amazon's storage and review cover customers who are not eligible. These are the three arrangements for a company operating as an Enterprise Frontier Safeguards (EFS) platform.